A platform engineer keeps a list of the tools his developers connect to their coding assistants. For each one he records what it is, how mature its maker says it is, and where its code can be read.

For TestDino Plugins, his entry is short, because the README's Plugins & Integrations table lists a single integration:

| Integration | Description | Repository | Status |
| --- | --- | --- | --- |
| testdino-mcp | Remote MCP server for AI coding agents | testdino-hq/testdino-mcp | Stable |

He records testdino-mcp as the remote MCP server, meaning the hosted service through which AI coding agents reach TestDino test data. The Stable status is TestDino's own label. The server's code is on GitHub at github.com/testdino-hq/testdino-mcp.